**Q: Which environment networking option in Claude Managed Agents actually fences in the web tools? And if I allowlist a host for them, is that private to the tool?**

Only `limited` does. An environment is the config for the sandbox where the agent's tools execute, and of its `networking` choices, `limited` is the single one that restricts `web_fetch` and `web_search`. It holds them to the hosts named in the environment's `allowed_hosts`. With `unrestricted` networking, the environment puts no such limit on the two tools.

The allowlist is not private to the tools. A site you put in `allowed_hosts` so that `web_fetch` can read it is opened to the sandbox as well. An empty list has its own effect: under `limited` networking with no hosts in `allowed_hosts`, the web tools return no page or search result.